A spreadsheet of a Claude Enterprise organization's plugin marketplaces typically needs a label, an owner and an origin for each row. The label is safe to store once, because a marketplace's `name` is fixed for its lifetime. The owner comes from `owner`, shaped as it is on a plugin, for instance `{"type": "organization"}`. The origin comes from `source`, which reads `github`, `gitlab`, `public_git` or `manual`. The Plugins API delivers all three in the object whose type is `plugin_marketplace`.